Reasoning that never appears in a Claude Sonnet 5.5 response still uses up the request's token limit, so a limit sized only for the visible answer leaves no allowance for thinking. Agentic coding calls for the largest value the model allows, 128,000, with the response streamed. In the Messages API that limit is `max_tokens`, spelled `MaxTokens` in C# and Go and `maxTokens` in Java and PHP.